Supported models for progress updates, the short notes written between tool calls on Claude Platform, number nine across four families. Sonnet has `claude-sonnet-5-5` and `claude-sonnet-5-6`. Opus has `claude-opus-5-5` and `claude-opus-5-6` (Claude Opus 5.6). Fable has three: `claude-fable-5`, `claude-fable-5-1` and `claude-fable-5-2` (Claude Fable 5.2). Mythos has `claude-mythos-5-1` and `claude-mythos-5-2`. The feature is in beta, and Messages API requests send `thinking-display-updates-2026-08-18` each time.